# Reading workspace changes in the Compliance API activity feed

Claude Platform's Compliance API lists a tenant's activities at `GET /v1/compliance/activities`. The tenant is the caller's parent organization, or the organization itself if it has no parent. When someone edits a workspace, the feed records an activity of type `platform_workspace_updated`.

Two fields carry the substance of the record. `workspace_id` is the tagged ID of the workspace that was updated. `updates` is an optional array in which each entry describes one changed field with three members: `type` names the field, `previous_value` holds its value immediately before the change, and `current_value` holds its value immediately after. Both values are strings.

An entry's `type` takes one of twelve values:

- `allowed_inference_geos`
- `default_inference_geo`
- `display_color`
- `external_key_config_id`
- `inference_data_retention`
- `max_api_key_age_hours`
- `max_api_keys`
- `max_members`
- `max_oauth_apps`
- `name`
- `tag_count`
- `unspecified`

Two kinds of entry need special reading. The four types that begin with `max_` are limits, and for them an empty value means that the workspace has no such limit. An empty `previous_value` on `max_members` says the workspace had no member limit before the edit, and an empty `current_value` says it has none afterward.

The other special case is `tag_count`. Its two values give the number of tags as a decimal string, so a move from `"2"` to `"3"` shows that the workspace now has one more tag than before. The feed never records tag keys or tag values, so the entry cannot say which tags are involved.